Something odd appears during QA for a running-club results tracker. The developer removed a colleague from the list of people allowed to try the prerelease Claude account login, yet a token that the server stored for that colleague still works an hour later. He's about to file a bug.

This is expected behavior for Sign in with Claude, which is in beta. The **Test users** list on an OAuth app's **Settings** tab controls who can sign in while the app is in testing. Removing an address doesn't guarantee that earlier tokens stop working: tokens the app holds for that person might work until they expire.

A new sign-in attempt is different. The colleague now sees a message that the app is in testing, and the app receives `access_denied` on return. To stop using the old tokens sooner, the developer can discard them from his own storage.